The review-reputation skill's example, in Anthropic's small-business plugin, recommends a personal call from the owner for a high-spending quiet customer who has just left a one-star review. In the Okonkwo Mechanical sample, the customer is Dana R., with USD 9,140 in lifetime spend. The suggestion to the owner reads: "For Dana I'd suggest the call rather than an email. She spent USD 9,000 with you and just left a one-star — an email reads as a mailing list."